Henrik leads a small team at a ticketing startup. A junior developer hands him a draft of extra checks for their automated security review, with entries like "bad API stuff", and Henrik wants a standard to edit it against.

The documentation for the Claude Code Security Reviewer Action, a GitHub Action that uses Claude to audit pull requests, gives five best practices for custom security scan instructions, the file of extra categories passed through `custom-security-scan-instructions`:

1. Be specific: describe clearly what constitutes each vulnerability.
2. Include context: explain why something is a vulnerability in your environment.
3. Provide examples: where possible, describe specific attack scenarios.
4. Avoid duplicates: check the default categories to avoid redundancy.
5. Keep it focused: add only categories relevant to your codebase.

By the first rule, "bad API stuff" needs rewriting into something as concrete as the documentation's "Field-level authorization bypass".